**Question:** I'm updating the onboarding wiki for our new hires. Which address should I list for Claude's developer documentation? Our old page says docs.claude.com.

**Answer:** List platform.claude.com/docs. Anthropic launched a new documentation platform at that address on November 19, 2025. The move put the documentation side by side with the Claude Console, whose address is platform.claude.com, with the stated aim of a unified developer experience. The previous site at docs.claude.com was set to redirect to the new location, so the link in your wiki was meant to forward readers. Writing the newer address saves your hires the redirect, and they see the docs and the Console under one domain.